# How to fetch one memory's text with curl on the Claude API

This procedure reads a single memory, meaning one text document kept in a memory store, through the beta Retrieve a Memory endpoint at `api.anthropic.com`.

**1. Collect the two IDs.** You need the ID of the store that holds the memory, which begins with `memstore_`, and the ID of the memory, which begins with `mem_`. They fill the string path parameters `memory_store_id` and `memory_id`. Put them in the shell variables `MEMORY_STORE_ID` and `MEMORY_ID`.

**2. Make your key available.** The command below reads it from `ANTHROPIC_API_KEY` and sends it as a bearer token in the `Authorization` header.

**3. Send the request.**

```bash
curl https://api.anthropic.com/v1/memory_stores/$MEMORY_STORE_ID/memories/$MEMORY_ID \
    -H 'anthropic-version: 2026-10-21' \
    -H 'anthropic-beta: agent-memory-2026-07-22' \
    -H "Authorization: Bearer $ANTHROPIC_API_KEY"
```

The beta value is `agent-memory-2026-07-22` and the version value is `2026-10-21`. The documented requests for Claude Platform on AWS and for Google Cloud (Anthropic managed) carry this identical pair of headers, so those two lines transfer unchanged if you later call the endpoint there.

**4. Read `content` from the response.** No extra option is needed to get the text. An optional query parameter named `view` decides whether `content` is included, and on retrieve operations its default is `full`. List, create, and update operations behave differently: they default to `basic`, which leaves the text out. If you have just created or updated a memory without setting `view`, this retrieve call is a direct way to see its content.